A shared Python helper at a language-tutoring company rejects any document-generation request whose tool type differs from `code_execution_20260521`. Its author copied that string from an example and assumed it was the only one allowed. Now the worksheet team, whose requests use `code_execution_20250825`, is blocked by the check.

The rule is stricter than the Claude API's. Agent Skills, such as the pre-built `pdf` Skill that generates PDF documents, require the code execution tool, and any current version of that tool satisfies the requirement. Both of these `tools` values work alongside `container.skills` in a Messages API request:

```python
tools=[{"type": "code_execution_20260521", "name": "code_execution"}]
tools=[{"type": "code_execution_20250825", "name": "code_execution"}]
```

The helper can accept either one. When a team switches versions, it should take the tool `type` listed on the code execution tool page. The model, for example `claude-opus-5-6`, still has to support code execution.